**Q: Our gateway exposes two IDs: a known model's ID with `-prod` appended, and `acme-sonnet`. How do I tell self-hosted Claude Managed Agents whether they take fast speed or `inference_geo`?**

Use each model's entry in `models.settings`, the file-only setting that changes the server's built-in model catalog by model ID. The `fast_supported` field says whether the model accepts `speed: "fast"`, and `inference_geo_supported` says whether it accepts `inference_geo`.

Your two IDs differ in what's mandatory. A model that you add requires `fast_supported`, unless its ID is a known model's ID followed by a hyphen and more text. The `-prod` ID fits that exception, so its entry may omit the field. The `acme-sonnet` ID doesn't fit, so its entry must include `fast_supported`.